**What happens to Claude Tag transcripts when a Slack channel goes away?**

*We're tidying up old Slack channels and might disconnect one workspace entirely. Will the Claude Tag transcripts still be in the Compliance API afterward?*

They won't. Claude Tag session transcripts come from sessions in the cloud, have no default retention period, and are controlled by your organization. They are deleted together with their channel or Slack workspace. Three actions trigger that: removing a channel, deleting it in Slack, and disconnecting a Slack workspace.

After any of these, the Claude Compliance API cannot return the transcripts. If you must retain them, export them to your own archive as you ingest them, so that the copies exist before your cleanup starts.